**Estimating what a TypeScript Agent SDK run has cost**

An app built on the TypeScript Agent SDK that wants a dollar figure for a run can read one from each result message. That figure is cumulative and is only an estimate, so it should not be presented as what the account was billed. It tracks exactly the calls that the per-model `modelUsage` map tracks and resets whenever that map resets. On a resumed session it also includes the totals restored from earlier calls. The field is `total_cost_usd`, present on both the success and error forms of `SDKResultMessage`.